**Giving Claude instructions that load when a task calls for them**

Someone who wants Claude to pick up a set of instructions when the right kind of task arrives can put those instructions in a file named `SKILL.md` inside a folder, adding reference files or scripts if the work needs them. When a task fits the description written in that file, Claude loads the package. This kind of folder is called a custom skill, and its format is defined by the Agent Skills specification at agentskills.io/specification.